**Annotated command: each line of a remote session list request**

The cURL request below asks the Compliance API for cloud (remote) sessions created on or after June 1, 2026. It works only for Claude Enterprise organizations.

```bash
curl --fail-with-body -sS -G \
  "https://api.anthropic.com/v1/compliance/apps/sessions/remote" \
  -H "x-api-key: $ANTHROPIC_COMPLIANCE_ACCESS_KEY" \
  -H "anthropic-version: 2026-10-21" \
  --data-urlencode "created_at.gte=2026-06-01T00:00:00Z" \
  --data-urlencode "limit=100"
```

**The URL.** This path lists session metadata and nothing more. Reading what was said takes one more call per session, to `GET /v1/compliance/apps/sessions/remote/{session_id}/messages`.

**The key.** `x-api-key` carries a Compliance Access Key that holds the `read:compliance_user_data` scope. List calls and transcript calls both count against the shared Compliance API rate limit and against a second request budget reserved for this pair of endpoints.

**The time bound.** `created_at.gte` takes an RFC 3339 timestamp. Its siblings are `created_at.gt`, `created_at.lt` and `created_at.lte`.

**The page size.** The value 100 repeats the default, and 500 is the maximum.

**What is absent.** The command sends no `organization_ids[]`, so results span every claude.ai organization that the key can read. As many as 500 values can narrow that. It sends no `order_by` either, so the default `order_by=created_at` applies and the newest session comes first.

The response is a JSON object with two parts. `data` is an array of sessions with IDs such as `cse_01WpQrStUvXyZaBcDeFgHjK6`. `next_page` is a token such as `page_AAEfMk93cXpYdGxrZXk`; send it as the `page` query parameter on the following request, and stop once it is `null`.